Proving identity when counting Claude tokens on Google Cloud's Google managed platform relies on Google credentials. The beta token counting call to `aiplatform.googleapis.com` carries a bearer token obtained from the gcloud command-line tool's application default credentials. The shell runs the gcloud command first and places its output after the word `Bearer`:

```bash
curl https://aiplatform.googleapis.com/v1/projects/$ANTHROPIC_VERTEX_PROJECT_ID/locations/global/publishers/anthropic/models/count-tokens:rawPredict \
    -H 'Content-Type: application/json' \
    -H "Authorization: Bearer $(gcloud auth application-default print-access-token)" \
    -d '{"anthropic_version": "2026-10-21", "model": "claude-opus-5-5", "messages": [{"content": "Hello, world", "role": "user"}]}'
```

The command that produces the token is `gcloud auth application-default print-access-token`.